**Q: What can I put in each item of the `fallbacks` array? I'd like the backup model to run with slightly different settings than my main one.**

Each item in the `fallbacks` chain of a Claude API `/v1/messages` request is a `BetaFallbackParam` from the beta Messages API, describing one substitute model to try after a policy decline. The `model` key is required. Four override fields are allowed alongside it: `max_tokens`, `thinking`, `output_config` and `speed`. An override sets that parameter for this attempt only, and it is validated as if the request were made to the entry's `model`, so the values have to be valid for the substitute. Any other key is rejected at parse time.

```json
"fallbacks": [
  {"model": "<substitute-model>", "max_tokens": 1024, "speed": "standard"}
]
```